Planning a move to a more recent Claude API version in a .NET codebase means planning a dependency upgrade. Because each request uses whichever API version was current at the release of the SDK's major version, the application stays on its present API version for as long as it remains on that major version. The step that moves it is upgrading the Anthropic C# SDK, installed from NuGet as `Anthropic`, to a new major version, such as 13.0.0 for API version `2026-10-21`.